An encrypted file, a payload over 128 MB on the first-party Claude API, or a request holding more than 600 pages each breaks a rule for sending PDFs to Claude. The page ceiling drops to 100 if the context window of the request is under 1M tokens, and the size ceiling differs from platform to platform. Password-protected files are excluded too. Because both numeric ceilings apply to the whole payload, content that accompanies the PDFs is included in the count. Together these form the three requirements of Claude's PDF support.